**Q: My custom status line in Claude Code vanished after the company pushed a hooks policy. I have `statusLine` in `~/.claude/settings.json` and got no error. What gives?**

The policy probably sets `allowManagedHooksOnly` to `true`. That managed key limits hooks to those your organization deploys, and it also makes Claude Code read `statusLine` and `fileSuggestion` from managed settings only. Your own value for either key is skipped with no warning.

What you see next depends on the managed settings. If they don't define `statusLine`, the status line is disabled. If they don't define `fileSuggestion`, `@` autocomplete falls back to the built-in file suggestion. While the policy is in place, a custom value takes effect only when your administrator puts it in managed settings.